Reconciling costs for a multi-thread Claude Managed Agents session by summing threads leaves a gap, for two reasons. Session running time is included in the session figure on top of thread costs, and rounding is applied separately to every figure. The values being summed are the `list_cost` entries in each thread's `usage`, which also reports that thread's `active_seconds`. The number to rely on is the session's own `list_cost`.